**IP allowlist operations added to the Admin API**

IP allowlist support in the Claude Platform Admin API launched in beta on December 9, 2026. It brought two operations: reading the organization's allowlist and replacing it. Both kinds of organization were covered, Claude Console organizations and Claude Enterprise (claude.ai) organizations. The beta has its own credential requirements, beta header and limits, so check those before writing a client against it.